**Scanning is running although nobody turned it on**

A Claude Enterprise organization may find that uploaded third-party skills and plugins are being checked for malicious content even though no admin enabled anything. That is the default for Enterprise organizations that never made a selection, wherever the feature is available (it isn't with CMEK, ZDR, or HIPAA configurations). Earlier decisions aren't overwritten: off stays off and on stays on. The setting in question is **Skill and plugin security scanning**.